A developer at a meal-kit company owns the service that uses Claude to answer recipe questions. It runs unattended on an old key linked to no one, and the team has agreed that the replacement should survive any one employee's departure. He isn't an admin and wants to know who should make the new key.

The old credential is a legacy workspace key, and the replacement the team describes is a service account key: a Developer API key that acts as a service account and stops working when that account is archived. On Claude Platform, ask an organization admin to create it.

His message to the admin can include the scope: the old key's workspace, unless the service needs more than one. If no service account exists yet, the admin creates that too, on the Service accounts page in the Claude Console.